**Q: Planning question from a heavy user. If I spend a limit reset in Claude today, does my weekly cycle restart from today, so my next regular reset comes seven days later?**

It doesn't. A limit reset, the occasional offer that restores usage on eligible Claude plans, leaves your weekly schedule alone. Your weekly limits go on resetting on their usual day and time, whenever you use the offer. Suppose your weekly limits normally reset on Friday and you use a weekly reset on Tuesday: the weekly usage limit goes back to full on Tuesday, and the regular reset still arrives on Friday. Keep that date in mind when choosing your moment, since a used reset can't be undone.